**Looking up API keys in a Claude API organization**

To get information about one API key in an organization, a caller with an Admin API key puts the ID of the key being looked up at the end of the path: `GET /v1/organizations/api_keys/{api_key_id}`. Dropping the ID gives `GET /v1/organizations/api_keys`, the request that lists keys. In the Claude API, the lookup by ID is Retrieve API Key (Admin API), and the listing is List API Keys.